The `openTelemetry` option of the Anthropic TypeScript client takes either a configuration object or the boolean `false`. Passing `false` to the constructor turns OpenTelemetry tracing off for the client being created. The setting belongs to that one client, so it can sit beside another client that is still traced.

```typescript
import Anthropic from "@anthropic-ai/sdk";

const client = new Anthropic();
const quietClient = new Anthropic({ openTelemetry: false });
```